A QA tester named Farida wants to keep the unprocessed images from a Zoom screen share on disk so that she can inspect them after the call, and she wants the file closed however the capture ends.

The example delegate in the partner-built Zoom plugin, from Anthropic's knowledge-work-plugins repository, does this with the Zoom Meeting SDK for Windows. Its `enableFileOutput` method opens `m_outputFile`, a `std::ofstream`, in binary mode. For each frame, `onRawDataFrameReceived` writes the Y (luminance) plane, then the U and V (chrominance) planes:

```cpp
// in enableFileOutput
m_outputFile.open(filename, std::ios::binary);

// in onRawDataFrameReceived
if (m_writeToFile && m_outputFile.is_open()) {
    m_outputFile.write(yBuffer, ySize);
    m_outputFile.write(uBuffer, uvSize);
    m_outputFile.write(vBuffer, uvSize);
}
```

`ySize` is width * height and `uvSize` is (width / 2) * (height / 2). Both `onRendererBeDestroyed()` and the class's destructor call `disableFileOutput()`, which closes the file if it is open and sets `m_writeToFile` to false.